Three suggestions at most, and none the owner already turned down in the same session: those limits govern what Claude proposes after a campaign is staged. The lead suggestion is typically the `growth-pulse` skill, triggered by "is my marketing working?" when posts begin to go out. The optional extras are `ad-manager` ("my ads") and `social-content-engine` ("make the content"), which serves the standing calendar. This is how the canva-creator skill in Anthropic's small-business plugin ends its run.